To plan a shooting day, a film production agent checks the weather, crew availability and location bookings, and the app sends each lookup's output back to Claude. The developer wants old reasoning discarded aggressively but worries that every returned lookup will wipe the plan midway.

Thinking block clearing, a beta context editing strategy on the Claude API, has a specific rule for where turns begin. A user message containing only `tool_result` blocks continues the assistant turn in progress. Any other user message starts a new turn, including one that mixes tool results with text. On `claude-opus-5-6` the Python arguments are:

```python
betas=["context-management-2025-06-27"],
context_management={
    "edits": [
        {
            "type": "clear_thinking_20251015",
            "keep": {"type": "thinking_turns", "value": 1},
        }
    ]
},
```

With a value of 1, the planning reasoning survives the run of lookups. Once a request ends with the director typing "now plan Tuesday", the thinking from every earlier assistant turn is cleared.